**`PreToolUse` and `PostToolUse` hooks for custom tools in Managed Agents**

The Claude Agent SDK's `PreToolUse` and `PostToolUse` hooks become ordinary client code in Claude Managed Agents (beta). A custom tool, declared as `{"type": "custom", ...}` on the agent, runs in your process, so your client sees each `agent.custom_tool_use` event before it responds. The hook logic goes in that handler. In this Python sketch, `stream` is the session's event stream and `get_weather` is your tool function:

```python
for event in stream:
    if event.type == "agent.custom_tool_use":
        # PreToolUse logic goes here
        result = get_weather(**event.input)
        # PostToolUse logic goes here, then send user.custom_tool_result
```